**"Allow it because it came from the desktop app" is a weak Inference hooks rule**

A security-critical verdict that hinges only on the reported product or app type stands on unverified information. Apps can supply those details about themselves, and Anthropic does not check the claim. In Inference hooks, which only Claude Enterprise organizations can use, a server may treat the values as routing hints, but a critical decision needs other grounds too. The warning covers both `source.client` and `source.application`.